Rosa runs the website for a small music school and has been asked to put video lessons inside the booking page. She can create Zoom meetings from her server, but she cannot tell whether the link she gets back is what an embedded player needs.

Her question is a common one. The Zoom plugin, a partner-built Claude plugin in Anthropic's knowledge-work-plugins GitHub repository, has a REST API skill with a concept page titled "Meeting URLs vs Meeting SDK Joining". The page names a forum confusion pattern made of three questions: "How do I generate a Zoom meeting URL server-side?", "How do I join a meeting via API?" and "Can I use `join_url` with Meeting SDK?"

It answers them by separating what the REST API returns from what the Meeting SDK uses. Rosa can find it at `partner-built/zoom-plugin/skills/rest-api/concepts/meeting-urls-and-sdk-joining.md`.